Minutes after a policy rollout at a radiology group, staff report that they can't get into Claude Desktop. The screen says "Sign-in is blocked by this device's configuration". The systems administrator, Ahmed, had just deployed a Claude Desktop policy to prepare these managed computers for Cowork (local mode) under the HIPAA configuration on Claude Enterprise.

This message points at the policy. It means Claude Desktop can't read the `forceLoginOrgUUID` value, the policy key that names the organization members' accounts have to be in.

Ahmed fixes it in three steps: he corrects the `forceLoginOrgUUID` value, deploys the policy again, and restarts Claude Desktop on the affected computers. A member signing in with an account outside the named organization produces a different message, "This account is not approved by your enterprise admin".